`/context` in Claude Code shows a **Memory files** list, which lets you verify personal preferences in a cloud session. After adding a setup script that writes `~/.claude/CLAUDE.md` to an Anthropic-hosted cloud environment, run `/context` in your next cloud session. If `/root/.claude/CLAUDE.md` appears under **Memory files**, Claude Code has loaded the file that the script wrote as user instructions.